**Pull request: create a Claude user profile during reseller onboarding (Python)**

**Why.** Companies buy Claude API access through our gateway. Each one needs a user profile, the record with a `uprof_` ID that lets Anthropic tell that customer's traffic apart from everyone else's.

**What changes.** The onboarding job makes one call with the Anthropic Python SDK:

```python
client = anthropic.Anthropic()

profile = client.user_profiles.create(
    access_type="passthrough",
    external_user_details={"reference_id": "cust-8f2a1c", "country": "US"},
)

print(profile.id)
```

`access_type="passthrough"` is there because these customers purchase API access. Customers who only use a product get an `application` profile, which results from omitting `access_type`.

The call returns an object whose `type` is `"user_profile"` and whose `id` looks like `uprof_011CZkZCu8hGbp5mYRQgUmz9`. The job writes `profile.id` to the customer record. Every service instance looks the ID up there, and none of them creates a profile for itself.

**Deliberately not sent.** The request has no `programs`, `enforcement_status` or `enforcement_actions`, since Anthropic sets all three:

- `programs` holds the customer's status in each Anthropic program that the API reports. The Cyber Verification Program is one, and the documented example shows it as `"cyber": null`. Attribution ignores this field.
- `enforcement_status` and `enforcement_actions` describe restrictions or bans that Anthropic has open on the profile. In the documented example of a new profile they read `"unrestricted"` and `[]`.

**Out of scope.** Customers who signed up before this change are not backfilled here. An organization may hold as many user profiles as it likes, but creation is rate limited, and exceeding the limit produces a `429` error with a `retry-after` header. The bulk backfill waits until we have contacted our Anthropic account team, who can raise the limit for it.